**`billing_policy`: omitted or set to `"self"`**

`billing_policy` is the Claude API request body field that chooses the payer in Linked billing, a Claude Platform OAuth beta. Two forms put the charge on you, the operator:

| Form | `user-profiles-billing-2026-10-01` beta header |
| --- | --- |
| Field left out | Optional |
| `{"type": "billing_policy", "bill_to": "self"}` | Required |

In both, the `anthropic-user-profile-id` header still carries the customer's user profile ID. Neither form is available to an organization that Anthropic has limited to billing customers, whose requests are refused with `linked_billing_required`.